An empty name, an overly long name, or a name with an unsupported character will each get a beta MCP connector request rejected by the Claude Messages API on Claude Opus 5.6 and Claude Sonnet 5.6. The colon in `localhost:8080` is one such character. The name can also come from conversation history, since server names in `mcp_tool_use` blocks (records of Model Context Protocol tool calls) are checked when sent back. The limits appear in the message of the resulting 400 response, whose error code is `mcp_server_name_invalid`.